**What can be read back about an environment variable secret**

A secret that is substituted into an agent's outbound requests cannot be read back from the Claude API, because `secret_value` is write-only. What the response does show is the variable's name in `secret_name`, the hosts where substitution applies in `networking`, and the part of the request that receives the value in `injection_location`. These fields form the `auth` object of a Managed Agents vault credential (beta) whose `auth.type` is `"environment_variable"`.

```json
{
  "type": "environment_variable",
  "secret_name": "EXAMPLE_TOKEN",
  "networking": { "type": "unrestricted" },
  "injection_location": { "body": false, "header": true }
}
```